Where does extended thinking go when an eval runner saves a Claude app's conversation? No role exists for it, so the text is attached to the turn that follows it, either an assistant reply or a tool invocation. Tool activity is treated differently, because the invocation and the returned output are each a turn. In `/claude-api build-eval` trace files, the invocation is `{role: "tool_call", name, content}` with pretty-printed arguments as content, the output is `{role: "tool_result", content}`, and the reasoning sits in the optional `thinking` field.

```json
{"role": "tool_result", "content": "{\"price\": 187.42}"}
```